Last Tuesday, a dozen style guides disappeared from a marketing agency's copywriting assistant. On Friday the team switched on the Compliance API, opened its Activity Feed to find out what happened, and saw no entries for Tuesday.

Those entries will never appear. The Activity Feed is the Compliance API's log of operations, and for the Files API it records uploads, content downloads and deletions (the last as `platform_file_deleted`) made from the Claude Console, a CLI sign-in or a Developer API key. It captures them only while the organization's Compliance API is on. Operations that occur while it is off go unrecorded, and the records can't be recovered later. The agency's trail begins on Friday. Any team that plans to use the feed as its Files API audit trail has to turn the Compliance API on before it needs the history.